**Handover memo to a new Claude Tag administrator**

Welcome to the team. You now hold an Enterprise Admin API key for the Claude Tag API, which is in beta and available to Claude Enterprise organizations only. Part of your job is maintaining domain entries, the rules inside a Bundle that allow or block Claude's network requests to specific hosts. Four points deserve your attention first.

Your key is powerful. Because it carries the `write:claude_tag` scope, it can allow new hosts and remove block entries that other people created, and either action expands what Claude can reach. Only read-only entries are safe from deletion through the API. Please don't share the key, since we limit its holders on purpose.

Cleanup is not always harmless. Everyone expects that deleting a block entry may open access, but deleting an allow entry can do so too. An allow entry that permits only some methods or paths causes unmatched requests to that host to be refused. Once it's removed, the environment (Claude's sandbox) might let those requests through.

Edits land quickly and broadly. Within about a minute, a change applies both to new Slack threads and to threads where Claude is partway through a task, so think about work in progress before you make one.

Finally, one of our Bundles is off limits to scripts. The Bundle that our on-call setup attaches belongs to the set that the API can't change, so make any edits to it in claude.ai.